**Version 0.1.70 as a fallback for Claude Science on Linux**

Version 0.1.70 of the Claude Science desktop app (closed; Claude Science is now in Claude) is the version you can go back to when `claude-science update` leaves the Linux sandbox unable to start. This covers `Sandbox unavailable:` errors saying `bwrap not found in` a list of folders, `bwrap was found on PATH at` a path, or `socat is required for Linux sandbox networking`. The fallback has a limit: if Anthropic requires a later version, Claude doesn't reply on 0.1.70 until you update.